Henrik maintains kiosk software for a chain of coworking spaces. After a config change, the Windows kiosks stop signing in to Zoom, and he suspects that the credential string they load is not what he thinks it is.

The first troubleshooting step in the Zoom plugin's Windows Meeting SDK authentication guide is to inspect the JWT (JSON Web Token) that the app passes for authentication. It suggests printing the length and the first 30 characters:

```cpp
std::cout << "JWT length: " << jwt_token.length() << std::endl;
std::cout << "JWT preview: " << jwt_token.substr(0, 30) << "..." << std::endl;
```

The guide's sample expected output is:

```
JWT length: 358
JWT preview: eyJhbGciOiJIUzI1NiIsInR5cCI...
```

In that sample the token begins with `eyJ`, which gives Henrik something to compare his kiosks' output against.